**One stop was instant, the next one lagged**

Two attempts to halt the same Claude Managed Agents (beta) agent can feel quite different. On the first, the model was generating a reply, and the reply ended right away. On the second, the agent had tool calls executing, and the halt took more time to land. Both outcomes are expected. An in-progress model response is cut off immediately, whereas tool calls that are still running can delay the moment when the agent applies the `user.interrupt` event.